**Coloring the diff of a rejected edit in Claude Code**

After you reject an edit, Claude Code shows the diff in a dimmed form, and its line backgrounds have their own custom theme tokens, apart from the regular `diffAdded` and `diffRemoved`. Added lines in the rejected edit's diff use `diffAddedDimmed`, and removed lines use `diffRemovedDimmed`. Override them in a theme saved under `~/.claude/themes/`:

```json
{
  "name": "Muted rejects",
  "base": "light",
  "overrides": {
    "diffAddedDimmed": "#e8f0e8",
    "diffRemovedDimmed": "#f2e6e6"
  }
}
```